For Claude Sonnet 4.6 and Claude Opus 4.6, extended thinking (a Messages API reasoning budget set with `budget_tokens`) has a single status wherever it is listed: deprecated. The platforms that list these two models for the feature are the Claude API, Amazon Bedrock (bedrock-runtime), Claude Platform on AWS, Claude Models on Google Cloud (Anthropic managed), Claude Models on Google Cloud (Google managed) and Microsoft Foundry hosted on Anthropic. Adaptive thinking is the recommended alternative to the deprecated setting.